A deprecation notice that had cluttered the logs of a meditation app's script generator vanished after an upgrade, and at the same moment one branch of its streaming code stopped running. The branch looked like this:

```python
if isinstance(x, anthropic.Stream):
    ...
```

The value `x` came from `client.messages.stream()`. In the 0.x `anthropic` Python SDK, a compatibility shim let that check match such objects, and it came with a `DeprecationWarning`. Version 1.x removed the shim and the warning together, so the check now returns `False` for those objects. The same is true of checks against `AsyncStream`.

The repair is to test for the helper's own type:

```python
from anthropic.lib.streaming import MessageStream

if isinstance(x, MessageStream):
    ...
```

Async code uses `AsyncMessageStream` from the same module. `anthropic.Stream` remains correct for a raw `create(stream=True)` stream.